**Computer access capability (Claude Enterprise custom roles)**

Computer access is a custom role capability on Claude Enterprise plans. It lets members reach their computer's files, apps, and browser from scheduled tasks, Claude on the web, or Claude Mobile. It also applies to chats in the new unified Claude experience, which combines chat and Cowork, when those chats connect to a user's computer. Two things fall outside it. Sessions run from Claude Desktop on that computer aren't affected, and neither is Claude Code remote control, which is a separate capability.